# Troubleshooting: An MCP Client Cannot Locate the Authorization Server

**Applies to:** protected Model Context Protocol (MCP) servers on HTTP-based transports, under the authorization specification version 2026-07-28.

**Symptom:** a client reaches your MCP server but does not work out where to get an access token.

**Background:** tokens are issued by the authorization server, which also interacts with the user if that is needed. It can be hosted with the MCP server or operated as a separate entity, so a client has to discover it. Discovery has two stages, and either one can be the cause.

**Check 1: Does the MCP server advertise its authorization servers?** The vehicle for this is OAuth 2.0 Protected Resource Metadata (RFC 9728). Implementing it is a MUST for MCP servers. If it is missing, the fault is on the server side, because clients depend on it.

**Check 2: Does the client read that metadata?** Using Protected Resource Metadata for authorization server discovery is a MUST for MCP clients. A client that simply assumes the authorization server is hosted with the MCP server has skipped this requirement.

**Check 3: Does the second stage succeed?** After learning which authorization server to use, the client determines its endpoints and supported capabilities through authorization server metadata discovery. The authorization server MUST offer RFC 8414 metadata, OpenID Connect Discovery 1.0, or both, and the client MUST be able to use either.

**Check 4: Are the detailed rules met?** Compare both implementations with the specification's normative Authorization Server Discovery requirements, which they MUST follow.

For problems inside the authorization server itself, look beyond the MCP specification, which treats those implementation details as out of scope.